**`cowork_session_updated` (Claude Compliance API)**

`cowork_session_updated` is an activity type returned by `GET /v1/compliance/activities` that records an update to a Cowork session. `cowork_session_id` is the tagged ID of the updated session, such as "sess_01HX...". The optional `claude_project_id` is the tagged ID of the project that the session was moved to, if any, such as "claude_proj_01HX...". That field is absent when the session was removed from its project.

```json
{
  "type": "cowork_session_updated",
  "cowork_session_id": "sess_01HX...",
  "claude_project_id": "claude_proj_01HX..."
}
```

Other fields, including `actor`, are omitted here.